The Linked billing approval flow has three participants: the customer's browser, the product's back end, and `auth.claude.com`. The last of these hosts Claude's approval page, where the customer approves the developer's OAuth app, and it also receives the code exchange from the back end. In OAuth terms, the whole sequence is the authorization code flow with PKCE. Linked billing belongs to Claude Platform OAuth, a beta service, and lets customers pay for a product's Claude usage through their own Claude organization.